**How do I keep a Claude Managed Agents agent on a handful of sites? I'm working in Go.**

Put a domain list on the `web_search` and `web_fetch` entries inside the `configs` of the agent toolset, the built-in tools declared as `agent_toolset_20260401`. Alongside `enabled` and `permission_policy`, both entries take `allowed_domains`, naming the only hosts the tool may reach, or `blocked_domains`, naming hosts that are off limits to it. For a short approved list, use `allowed_domains`.

Casing depends on the SDK. Go and C# call the fields `AllowedDomains` and `BlockedDomains`, while Java and PHP use `allowedDomains` and `blockedDomains`. In Go the array holding the entries is `Configs`. Each tool has its own list, so restricting search does not restrict fetch; set a list on both entries if both need limits.